Tomasz, a maintainer, sees a newer Model Context Protocol (MCP) proposal scheduled ahead of his older one and suspects favoritism. The ordering rules in MCP's SEP-3398, accepted on 2026-10-14, can explain it. Release managers, who coordinate each release cycle, fill an agenda with ready formal reviews first and optional pre-reviews after them. Inside each of those two categories, proposals aligned with the roadmap go ahead, and the remaining order follows readiness date with the oldest first.

A newer roadmap-aligned proposal therefore outranks an older unaligned one in the same category. Tomasz can compare review type, roadmap alignment, and readiness date in the public SEP review queue. If the managers departed from the usual order, the reason for that scheduling exception is recorded there too. Being in the queue does not guarantee him review time, nor a place in a release.